During a design review, a network security analyst named Oyelaran asks whether a prompt-injected agent could still leak data out of the cluster even though web traffic is blocked.

For the Kubernetes hosting tier of the Claude Agent SDK in Anthropic's claude-cookbooks repository, one channel remains. Its NetworkPolicy blocks outbound traffic from agent pods except to the egress proxy (port 443), which forwards requests to the Anthropic API, and to DNS (port 53). There is no DNS-level egress control. Port 53 stays open to any resolver so that node-local DNS caches keep working, and the README acknowledges that this leaves DNS tunneling as a residual exfiltration channel.

Whether Oyelaran can narrow it depends on how the cluster resolves names. If it talks to kube-dns/CoreDNS directly, a note in `manifests/network-policy.yaml` shows how to tighten the rule, so that file is where he should start.